Marta runs the website of a regional cookbook publisher. She wants people who ask Claude about a recipe to be able to reach her pages, but she doesn't want new recipes collected for AI model training. She assumed the choice was all or nothing.

Anthropic splits its web access across three robots, which gives website owners transparency and a separate choice for each purpose. ClaudeBot gathers public web content for model development. Claude-User retrieves web content at a user's direction, when someone asks Claude a question. Claude-SearchBot navigates the web to improve search results. Marta can limit one and leave the other two enabled by naming only ClaudeBot in the robots.txt file in her site's top-level directory:

```
User-agent: ClaudeBot
Disallow: /
```

She repeats the rule on every subdomain she wants to opt out.